**Q: First day on a new team, with a huge repo and nobody free to walk me through it. What should I ask Claude Code first?**

Begin with the overall picture. The Claude Code prompt library offers this prompt for getting oriented in a new repository:

```
give me an overview of this codebase: architecture, key directories, and how the pieces connect
```

It asks for three things at once: the architecture, the directories that matter most, and the way the parts link together.

When you later need to find where a particular thing happens, ask Claude Code a plain question about the behavior:

```
where do we validate uploaded file types?
```

That question describes what the code does without naming a file or function. Replace file-type validation with whatever behavior you are trying to locate.